`roadtrip-planner/` is a Claude Managed Agents quickstart that plans national park road trips in a Next.js chat built directly on a session, with no chat framework and no database. It demonstrates four API features on one screen. Tokens stream as `event_deltas` through a thin SSE proxy. Vault credentials are injected at a header or in a JSON body using `injection_location`. A per-session model override comes from `agent_with_overrides`. Finally, a `multiagent` coordinator hands its draft to a reviewer agent on the same event stream.